Claude Code's `managed-settings.json`, the file-based form of an organization's managed settings, tolerates a single bad entry as long as the file itself parses as JSON. With one invalid entry present, the remainder of the policy in the file stays in effect. This tolerance doesn't extend to syntax errors: a `managed-settings.json` that isn't valid JSON makes Claude Code refuse to start and print an error naming the file.